Why do so many promising compounds consume years of bench work and then vanish? A biotech program manager reviewing a crowded pipeline asks exactly that. Garvan Institute Chief Scientific Officer Sarah Kummerfeld, interviewed by Anthropic about the institute's adoption of Claude, pointed out that the percentage of drugs that get through every stage and actually reach the market is tiny compared with the number in research and development. She saw two ways AI helps. First, it allows a better job of screening hypotheses, so that researchers are not spending a huge amount of lab time "on things that are not going anywhere." Second, it lets teams integrate many different data sets and bring them together in ways that weren't possible before.